An older Claude model that receives thinking blocks it cannot read runs its turns without that reasoning, even though the harness changed nothing in the history. No history edit repairs this. The owner of the product has to choose how conversations are routed, which is why these cases are tallied by conversation and by turn, apart from prefix breaks. The Claude API marks them with `model_binding_mismatch`, and a report lists them as "reasoning lost by routing".